A reader of the Anthropic Education Report may want every AI fluency behavior that it cites in a single list, with a picture of each behavior in practice and concrete tactics to try during daily work. Claude Academy provides that quick reference as a tutorial in the AI Fluency collection, titled "The 4 Ds of AI Fluency — Behavioral Indicators".